To process a season of drone surveys, a vineyard-mapping startup planned to copy its image folder and MCP credentials to each helper. Neither step is needed in Claude Managed Agents (beta). When the agent starts a workflow run, the execution of a program that runs many agents, all of the run's threads work in the session's sandbox and see the same files. Files from a memory store that the session mounts are included. An inline agent, one the workflow defines itself, uses its MCP servers with the credentials the session resolves for them.

Conversation history is the exception, since each thread has its own. A helper that noticed a mislabeled parcel hasn't told the others just by saying so in its conversation. Because the files are common to all threads, the developer can ask for one output file per parcel so that helpers don't write to the same path.